**I read about "Remote Assist" in Zoom Cobrowse and figured it means the agent can just move around the customer's page whenever they like. True?**

Not quite. Remote Assist in the Zoom Cobrowse SDK lets the agent scroll the customer's page, and it does so with the customer's consent. The capability that the zoom-cobrowse-sdk skill describes is scrolling, and the consent condition is part of that description: "Agent can scroll customer's page (with consent)". That skill ships in the partner-built Zoom plugin in Anthropic's knowledge-work-plugins repository, and it points to `examples/remote-assist.md` as its guide to the feature.